**Which admin actions make Anthropic test our encryption key?**

*For our runbook I want to list what our admins can do that causes Anthropic to exercise the key, so the people reading AWS logs can line events up with actions. What goes on the list?*

Put three actions on it. On Claude Platform and Claude Enterprise, Anthropic checks a customer-managed encryption key (CMEK) whenever you:

1. Verify the key.
2. Attach the key to a workspace.
3. View the key on claude.ai.

The third is easy to overlook, since viewing changes nothing. For a key in AWS KMS, every one of these checks adds four expected access-denied errors to CloudTrail, so an admin who verifies a key and then attaches it to a workspace triggers two checks and eight such entries.